# Reading a Go poller loop option by option

The snippet below belongs to an orchestrator for a self-hosted Claude Managed Agents environment. It claims work items from Anthropic's queue and hands each to `dispatch`, the team's own function for starting a per-session container.

```go
poller := environments.NewWorkPoller(ctx, client, environments.WorkPollerOptions{
    EnvironmentID:      environmentID,
    EnvironmentKey:     environmentKey,
    BlockMs:            param.Null[int64](),
    ReclaimOlderThanMs: param.NewOpt[int64](2000),
    Drain:              true,
    AutoStop:           param.NewOpt(false),
})
for poller.Next() {
    dispatch(poller.Current())
}
if err := poller.Err(); err != nil {
    return err
}
```

**`BlockMs`.** The null value asks for non-blocking polls and matches `block_ms=None` in Python. A numeric value has to lie between 1 and 999.

**`ReclaimOlderThanMs`.** If a worker dies while it holds the lease on an item, this option (`reclaim_older_than_ms` in Python) lets the poller claim that item again.

**`Drain`.** With `true`, polling stops once the queue is empty, which ends the loop.

**`AutoStop`.** Automatic stopping posts a stop signal after the iterator exits. Here each launched container makes its own stop call, so the option is turned off, and in Go that is written `param.NewOpt(false)`.

**The three methods.** `poller.Next()` advances, `poller.Current()` returns the item, and `poller.Err()` is consulted after the loop.

**What the loop leaves to `dispatch`.** Not every work item represents a session. An orchestrator that starts containers itself has to skip any item whose `work.data.type` is not `"session"`, so `dispatch` needs that test before it launches anything. The test is unnecessary in a loop that passes each item straight to `worker.HandleItem(...)`, because that method, like Python's `handle_item`, already performs the check.